The Ubuntu Dockerfile in the partner-built Zoom plugin's Meeting SDK Linux reference (anthropics/knowledge-work-plugins) builds on `ubuntu:22.04` and sets `DEBIAN_FRONTEND=noninteractive` to prevent interactive prompts. One `apt-get` step then installs build tools, X11/XCB libraries, D-Bus, GLib and graphics libraries, curl and OpenSSL packages, `pkg-config` and PulseAudio.

```dockerfile
FROM ubuntu:22.04

# Prevent interactive prompts
ENV DEBIAN_FRONTEND=noninteractive

# Install dependencies
RUN apt-get update && apt-get install -y \
    build-essential cmake \
    libx11-xcb1 libxcb-xfixes0 libxcb-shape0 libxcb-shm0 \
    libxcb-randr0 libxcb-image0 libxcb-keysyms1 libxcb-xtest0 \
    libdbus-1-3 libglib2.0-0 libgbm1 libxfixes3 libgl1 libdrm2 \
    libcurl4-openssl-dev openssl ca-certificates pkg-config \
    pulseaudio pulseaudio-utils \
    && rm -rf /var/lib/apt/lists/*
```